**What to write in the log when trouble is reported**

A water utility's agent reviews meter readings district by district in background jobs. The developer's handler for problem reports logs nothing useful and deletes the job record at once.

Claude Managed Agents (beta) sends `workflow_run.error` in two cases: an error of a workflow run (the execution of a program the agent wrote to run many agents), or a start that the server refused. Its `error` has a `type` and a `message` that is safe to log, so the handler can record both.

The event isn't the run's end. Check `workflow_run_id` next. If it's `null`, no run started and there is nothing to track. Otherwise keep the record until `workflow_run.status_ended` arrives. A run that ends in `error` gets `workflow_run.error` first, with the same error, so the utility will see that error on both events.